Arjun leaves his workstation running `claude remote-control` so that he can start Claude Code sessions from his tablet. He expected a connected server's code review routine to be there, but Claude can't load it in those sessions.

The routine is an MCP skill, a skill supplied by a Model Context Protocol server, and `claude remote-control` server mode has its own limits. In that mode, MCP skills aren't supported in any of these cases:

- The account is on a Team or Enterprise plan.
- Claude Code is older than v2.1.349.
- The session wasn't started at claude.ai/code or in the Desktop or mobile app.

Arjun is on a Max plan, so the first case doesn't apply. He updates Claude Code to v2.1.349 or later and starts his sessions from claude.ai/code or the mobile app.